502, 503, 504 and 529 are the Compliance API's transient error statuses. Retry them with exponential backoff, meaning progressively longer waits between attempts, but do not retry when the `x-should-retry` response header is `false`. Three kinds of error are exceptions to this general rule: local sessions (sessions that run on users' machines) being temporarily unavailable, deletes that were not run, and security posture errors.